An agency maintains chat assistants for a dozen clients, among them a ski resort and a wedding venue, each pinned to a different Claude model. The lead engineer wants to know which model IDs are supported for cheaper caching when a refused request is retried elsewhere.

The feature is fallback credit, a Claude Platform beta enabled with the header `fallback-credit-2026-07-01`. It lists ten supported models in four families:

| Family | Model IDs |
| --- | --- |
| Opus | `claude-opus-5`, `claude-opus-5-5`, `claude-opus-5-6` |
| Sonnet | `claude-sonnet-5-5`, `claude-sonnet-5-6` |
| Fable | `claude-fable-5`, `claude-fable-5-1`, `claude-fable-5-2` |
| Mythos | `claude-mythos-5-1`, `claude-mythos-5-2` |

The engineer can compare each client's configured ID with this table, then add the header to every request that might be refused, since only those refusals carry a credit token.